The Claude 4.6 generation marks the point where the Claude API's model ID format changed. Models released before it include a snapshot date, and models from 4.6 on leave the date out:

```text
Before 4.6:     claude-{name}-{major}-{minor}-{YYYYMMDD}
4.6 and later:  claude-{name}-{major}[-{minor}]
```

Claude Haiku 4.5 falls on the earlier side, with the ID `claude-haiku-4-5-20251001`. Claude Opus 4.6 falls on the later side, with the ID `claude-opus-4-6`.